How many `-H` arguments does Anthropic's sample `curl` call to the Claude Messages API use when it authenticates with an `ant` CLI login? Three. One passes the access token as a bearer credential, one gives the version value `2026-10-21`, and one declares `application/json`. An API key is not involved, so `x-api-key` is absent. The headers are `Authorization`, `anthropic-version` and `content-type`:

```bash
-H "Authorization: Bearer $(ant auth print-credentials --access-token)" \
-H "anthropic-version: 2026-10-21" \
-H "content-type: application/json" \
```